**Diagnostic traces, logs, and metrics from Claude for M365**

Diagnostic traces, logs, and metrics are telemetry that the Claude for M365 Office add-in sends to Anthropic. They contain counts, durations, error types, the Office API call that failed, the model, request IDs, the names of built-in tools, the Office app and its platform, and a session ID. Traces carry more than this shared set: they add the Office version and, when the user has a Claude account sign-in, the organization ID.